An operations specialist sees a list of a family's accounts on the estate planning system, each with an owner and a payee at death. She asks whether that list shows what the family wants or only how things are currently set up.

In the estate-and-tax-brief skill from Anthropic's Claude for Financial Advisors plugin, it shows how things are set up. The estate platform's balance sheet lists each major asset or account, how it is owned and who it pays on death, as the platform (for example Wealth.com) has it on file. The skill treats that as the record as it stands, not as the plan's intent. It can therefore stand in for the custodian on the "actual" side of Step 4, which covers what the accounts really show. Intent comes from the plan structure: the trusts, what each should hold, and who inherits what.